Quality-adjusted life years saved per $100 invested is one way to measure a neglected disease project. For sustainability work the measure can be tons of CO₂ equivalent prevented × cost-effectiveness, and for equity work, reduction in a disparity metric × number of people affected. A frugal science project can be judged by how many children in low/middle-income countries gain access to microscopy. These four are the sample alternative metrics in Phase 4 of Optimization Function Selection, a reference in the scientific-problem-selection skill of Anthropic's bio-research plugin.